`budget_tokens` and `max_tokens` do different jobs in extended thinking, the deprecated fixed-budget mode of the Claude Messages API. The first is a target for thinking, and a supporting model such as Claude Opus 4.5 can finish well below it. The second is the only hard limit on the request. Two rules bind the budget: it must be at least 1,024 tokens, and it must be smaller than `max_tokens` so that the answer has room.